**How far behind an SSH host's preinstalled programs can be**

Ten is the number to plan around: a host's preinstalled Claude Code may trail the device's own version by at most ten in its last number, with 2.1.347 as the floor. The host's remote server qualifies if it shipped alongside a Claude Code version inside those bounds. An exception covers 2.1.347 through 2.1.358, all of which Claude Desktop 20.3155.0 through 20.12914.0 accept. These rules apply where the exact version is missing from the host, and Claude Desktop then picks the newest accepted older copy.